**Thinking, effort, task budget, and compaction on the Messages API**

These four request-level parameters tell Claude how hard to work and how to manage its own context during long agentic tasks. The June 25, 2026 Claude Cookbook harness, which tests `claude-sonnet-5-5`, uses adaptive thinking, maximum effort, and a 3,000,000-token task budget. Task budgets and compaction are betas, enabled with `task-budgets-2026-03-13` and `compact-2026-01-12`. The Python values for the first three parameters are:

```python
THINKING = {"type": "adaptive"}
OUTPUT_CONFIG = {
    "effort": "max",
    "task_budget": {"type": "tokens", "total": 3_000_000},
}
```